A short piece of text such as `X=512, Y=384` is the reply an application sends when Claude asks where the cursor is during computer use. The numbers are in screenshot pixels, the pixel space of the full-display screenshots the application returns. In the `computer_toolset_20260801` toolset, the request for this information is a `tool_use` block whose `input` is `{}` and whose `name` is `cursor_position`.